Camila, a junior developer, is putting her organization's events on a timeline for an operations dashboard. She declared the time field as an integer, and her parser fails on the first record.

Her data comes from `GET /v1/compliance/activities`, the endpoint of Anthropic's Compliance API that lists activities. There, `created_at` is a string, and the example response shows its form:

```json
"created_at": "2019-12-27T18:11:19.117Z"
```

The value has a date, the letter `T`, a time with three fractional digits after the seconds, and a trailing `Z`. Camila should change her field to a string and parse it into a date-time value, using a format that accepts the fractional seconds. On activity types such as `workspace_spend_limit_updated`, `created_at` is optional, so her timeline code also needs to handle a record that has no timestamp.